Network secrets are how an Anthropic-hosted Claude Code cloud environment stores API keys and tokens for the services Claude calls. You add the key once on the environment and list the hosts it is for. The agent proxy then attaches the key to requests going to those hosts. Not every key fits this mechanism: one that the agent proxy can't attach stays in an environment variable, which anyone who uses the environment can read.